**How to gather references before moving to Claude Opus 5.6 or Claude Sonnet 5.6**

These steps suit a developer whose Claude API application runs on a previous Claude version and is headed for Claude Opus 5.6 or Claude Sonnet 5.6. They rely on Anthropic's migration guides, a part of the Claude Platform documentation written for moving from earlier Claude versions to the latest Claude models.

1. **Settle on the model.** When both candidates are still under consideration, review the Models overview, which provides performance comparisons.

2. **Open the guide named for that model.** For Claude Opus 5.6, read the Claude Opus 5.6 migration guide. For Claude Sonnet 5.6, read the Claude Sonnet 5.6 migration guide. Although the two models carry the same version number, 5.6, they do not share a guide. Each has a dedicated one.

3. **Read both guides if the application uses both models.** An application that will send some requests to Claude Opus 5.6 and others to Claude Sonnet 5.6 has two destinations, and therefore two guides apply to it.

4. **Keep the API overview nearby.** It is the place to check for detailed specifications of the Claude API.

5. **Review the Claude Platform release notes.** API updates are reported there.

6. **Contact support when a problem appears.** A developer who runs into any issue in the course of the migration can ask support for help, whether the destination is Claude Opus 5.6 or Claude Sonnet 5.6.